A program officer at a family foundation is reviewing an education nonprofit that uses AI to mark practice exams, and she wants to know how large and established it is before reading further. The organization is Pratham, which the Claude customer case study on Pratham calls one of the world's largest education nonprofits. According to that case study, Pratham was founded 30 years ago in India and reaches millions of children annually. Its programs span a wide range, from early literacy to vocational training. They operate in nearly every Indian state and have been adopted in more than 30 countries. The exam tool that caught her attention is Pratham's Anytime Testing Machine, a practice assessment system built with Claude.